An open-source maintainer noticed that each contributor using Claude Code set up tool permissions separately, so everyone ended up with slightly different rules for the same project. She wanted one set of rules that belonged to the project.

Since Claude Code 0.2.67, shared project permission rules can be saved in a file inside the project:

```
.claude/settings.json
```

She puts the project's permission rules in `.claude/settings.json`, and those become the shared rules for the project, so contributors have a common set and do not need to rebuild it one by one. The feature requires version 0.2.67 or later, so she notes that minimum in her contributor guide.